**How to run a Claude Code session while building an MVP**

Anthropic's guide "The Founder's Playbook: Building an AI-Native Startup" sets out a routine for founders who build a minimum viable product (MVP) with Claude Code. The routine guards against scope creep without friction, which the guide names among the defining failure modes of AI-era MVPs.

**Before the first feature.** Work with Claude on a scope document in three parts: what the MVP does, what it deliberately does not do, and feature amendment criteria. Those criteria spell out the specific evidence from real users that would justify an addition.

**Opening a session.** Claude Code becomes the primary build tool once architecture and scope are both defined.

1. Revisit the scope document.
2. Give the model CLAUDE.md, the markdown file that holds the project's architectural context.
3. Fill in a simple session template containing that context document, this session's specific task, and any constraints or patterns to observe.

**During the session.** Use Claude Code to generate, test, debug and iterate on the codebase. The Playbook asks founders to treat the session as the execution of product decisions already made, and to avoid slipping in new ones. New feature ideas will surface anyway. The guide's advice for them is to have Claude pressure-test whether each one is genuine signal from users or "founder enthusiasm dressed up as product thinking."

**Closing the session.** Add a brief log entry to the context document that records what was built, which decisions were made, and what assumptions the session introduced. The guide puts the cost at five minutes per session and calls it cheap insurance against architectural drift that compounds into an unmanageable codebase.

The Playbook states the aim as "a codebase whose structure you can explain, not just a codebase that runs."